**Q: Several commands failed in my first test session with the OpenShell quickstart for Claude Managed Agents. That means the policy is too strict and should be relaxed, right?**

Not on that evidence. The `openshell-sandbox` skill in anthropics/claude-quickstarts says three of the five test commands in the first session are supposed to fail, and it tells Claude not to loosen the NVIDIA OpenShell policy to make an error go away. The test asks the agent to write to `/workspace`, `/tmp` and `/etc`, and to `curl` both `https://example.com` and `https://api.anthropic.com/v1/models`, while the policy allows writes only under `/workspace` and `/tmp` and only six API routes. The skill says to keep `enforcement: enforce` and `compatibility: hard_requirement`, because the defaults for both settings let violations through.